**Once `/ai-inventory` has a system's role and tier, does it look up our EU AI Act obligations from some matrix?**

It doesn't. The `/ai-inventory` skill in the ai-governance-legal plugin, part of Anthropic's claude-for-legal repository, tells Claude not to declare obligations from a table, and it contains no hardcoded role × tier → obligations table. If you ask about obligations for a system, Claude is to do the analysis in conversation, tagged `[verify]`, and to route anything that needs a formal record to `/aia-generation`, which produces the formal impact assessment. The skill explains the choice: article mapping is complex, the AI Act is phasing in through 2027, and "Confident-and-wrong on a compliance obligation ends up in a board memo." It treats the inventory as a registry, with the lawyer owning the obligation analysis.